The Make plugin for Claude covers three actions, according to its Claude marketplace listing: building, running, and managing Make automations and AI Agents. A user can do all three from Claude Chat, Cowork, or Claude Code. The listing adds that the automations and agents are connected to the apps and data they need.